# Reference: how people sign in to Claude for Government and get accounts

This comparison applies to agencies moving from Claude for Government Web, the retired web app, to Claude Desktop connected to Claude for Government.

| Who | Where | How |
|---|---|---|
| First administrator, before single sign-on is connected | Browser, at the Claude for Government address followed by `/gateway` | The sign-in page can email a single-use sign-in link |
| Each user | Claude Desktop, installed by the user or received from IT | Chooses **Sign in with your organization**, then optionally runs the Claude for Government Web import |

**Account creation.** A user's account comes into being in one of two ways. A routing rule creates it the first time the person signs in, or SCIM provisioning creates it ahead of time. Working single sign-on isn't enough by itself: users who are told they haven't been added to an organization need a routing rule that covers them.

**A dependency on the old application.** Single sign-on may still run through the application that the agency's identity provider holds for the web app. To find out, look at the **Single sign-on** card on the Identity and access page and compare its **Redirect URI / ACS URL** with that application. A match means Claude for Government signs people in through it. In that case, deleting the application ends single sign-on for all users, and taking particular users out of it can end theirs. Do the comparison before deleting the application.